# How to give a group Claude Code in Claude Enterprise

Claude Code is a surface, meaning one of the places where members use Claude, and Claude Enterprise grants it the same way as any other. It has one additional requirement: because it runs inside your engineering environment, it carries a boundary configuration that the other surfaces lack.

1. **Turn Claude Code on for the organization.** The organization-wide switch is the upper limit on access. If it stays off, nobody has Claude Code, even members whose role allows it.
2. **Attach Claude Code to the role applied to the group.** Every Custom-role member of that group then gets it. The organization switch and the role grant must both allow the surface, so neither step is enough alone for these members.
3. **Leave it off the roles of groups that should not have it.** A group whose role doesn't carry Claude Code doesn't gain access to it.
4. **Have the boundaries written.** They live in Claude Code's managed settings and define which files, commands and network destinations Claude Code can reach for each group. The author is usually the platform or engineering lead, who knows each team's repositories, and not the person running the rollout.
5. **Agree on models.** The managed settings can also pin the default model that Claude Code uses. They do not govern which models are available to it. That list stays under the control of the Models page in your organization settings.

For a backend team, this means you switch Claude Code on and add it to the team's role, and your platform lead specifies the files, commands and network destinations it can reach for that team.